So that a reader can judge how fresh the competitor data is, a competitive analysis should state when the research was done. Anthropic's marketing plugin writes this into the output instructions of its competitive-brief skill, the skill behind the `/competitive-brief` command. Those instructions tell Claude to include the research date and to deliver the whole brief in a clearly formatted form.